**Prompt capture is already on in our OTEL pipeline. Should I build the session viewer on that?**

*I run our observability stack, and extending it would be the least work. The viewer needs to show what people asked Claude Code and Cowork and what came back.*

It can work, since OpenTelemetry (OTEL) logging for Cowork and Claude Code is able to capture prompts and responses. Anthropic's recommendation for retrieving the content of those sessions is still the Compliance API. Its session endpoints return retained transcripts, one per session, which matches what a viewer displays. To call them, use a Compliance Access Key with the `read:compliance_user_data` scope. These endpoints serve Claude Enterprise content only, so check that the sessions you want come from Claude Enterprise accounts.